# State trace: what the `previews` dictionary holds during one turn

This trace follows a Python SDK client through a normal turn in Claude Managed Agents (beta, header `managed-agents-2026-04-01`). The client opens the session-level stream with previews enabled, and only then sends its message, since deltas go only to an open connection that opted in.

```python
previews: dict[str, BetaManagedAgentsAgentMessageEvent] = {}

with client.beta.sessions.events.stream(
    session.id, event_deltas=["agent.message"]
) as stream:
    client.beta.sessions.events.send(
        session.id,
        events=[
            {
                "type": "user.message",
                "content": [{"type": "text", "text": "List the open TODOs."}],
            },
        ],
    )
    for event in stream:
        ...  # handled as traced below
```

The dictionary maps event IDs to snapshots, which are partial `agent.message` objects built by the helper `accumulate_managed_agents_event(previous_snapshot, event)`.

1. **`event_start` arrives.** No snapshot exists yet, so the call is `accumulate_managed_agents_event(None, event)`. A result other than `None` is saved under `event.event.id`, and the dictionary now has one entry.
2. **Each `event_delta` arrives.** The client passes `previews.get(event.event_id)` as the first argument and writes a non-`None` result back under `event.event_id`. The text so far is `"".join(block.text for block in preview.content)`.
3. **The buffered `agent.message` arrives.** The call `accumulate_managed_agents_event(previews.pop(event.id, None), event)` removes the entry, and the client renders the returned content as the record. The dictionary is empty again.
4. **`span.model_request_end` arrives.** Deltas for this model request are over. On this turn nothing is left to close. After an error or interruption, an entry might remain because step 3 never happened, so the client closes it and calls `previews.clear()`.
5. **`session.status_idle` arrives.** The loop breaks.

The text at step 2 can stop short of the full response, because the server might shed deltas under load.